**Q: Moving from the simple Managed Agents streaming loop to the reference loop in TypeScript. Can I reuse `callTool(name, input)` and `approvedByUser(name, input)` unchanged?**

Both need an update. In the reference custom tool loop for Claude Managed Agents (beta), these two functions that you write also take an `AbortSignal` as a third argument, and they should stop when it aborts. `callTool` runs your custom tool and returns its text, and `approvedByUser` asks a person whether the call may go ahead. The loop invokes them like this, with `call` being the tool use event:

```typescript
const approved = await approvedByUser(call.name, call.input, signal);
```

```typescript
text = await callTool(call.name, call.input, signal);
```

Accepting the extra parameter is only part of the change. The prompt code and the tool code each have to end their work once `signal` aborts.